Agents built with the Claude API give Claude a set of basic tools and let it plan how to use them. Their task completion is far more flexible than that of workflows, which are predefined series of calls to Claude, because Claude can combine the tools in unexpected ways to complete a wide variety of tasks. Agents also allow for a more flexible user experience.